The engineer at a catering business has the connection to its menu-costing server running and wants it available to staff in Claude. He needs to tell an administrator what to click.

In Claude Enterprise, an MCP server behind an MCP tunnel becomes available as a custom connector, which an Owner adds. He sends the Owner the connector URL, the authentication settings to choose, and any OAuth client ID. The Owner then works in claude.ai:

1. Go to **Organization settings > Connectors** and click **Add** or **Add connector**.
2. Select the custom connector option, and choose **Web** if asked for a type.
3. Enter the URL, check or enter the name, and choose the authentication settings.
4. Leave **Tunnel OAuth configuration** off and click **Add**.

Different steps can apply when the OAuth authorization server is inside the network or its source-IP allowlist blocks Anthropic.